**If Claude spends four minutes writing a report, how long do I have to send the next request and still reuse the cached prompt?**

On the default setting, plan for about one minute. A Claude API prompt cache entry has a minimum lifetime (TTL) of 5 minutes by default, and the clock starts when the request that writes or reads the entry begins. It does not wait for the response to end. Your window is the lifetime minus the generation time, here 5 minus 4.

Each use of the cached content refreshes the lifetime, again counted from the start of that request. When 5 minutes is too short, as with long responses that may delay the next request beyond expiry, use the 1-hour cache TTL that Anthropic also offers.